Before a first call with a young software business, a sales director wants four things: how much money it has raised, where it is based, who started it, and whether there are any connections to it in the network. Gathering these one by one takes most of his preparation time.

Harmonic, which can be added to Claude from the Claude marketplace on claude.com, provides detailed company profiles. The Harmonic listing says these profiles include funding, location, founders and network connections, which match his four questions directly. The profiles draw on Harmonic's proprietary data, which the listing says covers millions of companies and the people behind them. To use it, he opens claude.com/marketplace/plugins/harmonic and follows the "Add to Claude" link.